**Briefing: Tool-Centered Projects in the Bio-Research Plugin's Ideation Workflow**

*Subject.* The scientific-problem-selection skill in Anthropic's Bio-Research plugin contains an Intuition Pumps workflow, a set of systematic prompts and checks for generating research ideas. It handles two kinds of tool-centered proposal differently: building a platform, and carrying an existing tool into a new system.

*Building a platform is offered as a source of ideas.* Intuition Pump #6, "Create a Technology Platform," asks: "Instead of answering one question, could you build a platform that enables many questions?" The listed examples are universal genome delivery vehicles, antibodies for intracellular targets (not just extracellular ones), and AI that predicts the perturbations needed to reach desired cell states. The user is then asked what platform would transform how their field asks questions.

*Reusing a tool is flagged as a possible trap.* Trap #2, "Applying Existing Tool to New System," does not reject such work. It says that "Let's use CRISPR in my organism" can be valuable, while risking crowding and incrementalism. The outcome is conditional. The approach works when the user is enabling a field that truly needs the capability, and it fails when the tool is already widely applied. The self-check is whether the application will open new biological questions or just extend existing observations, and the skill tells Claude to help the user evaluate this honestly.

*The literature step bears on both.* In Phase 4, Literature Integration, Claude is instructed to use PubMed to determine the degree of competition and to identify relevant methodological advances. The same instructions cover assessing how general or specific the problem is and finding analogous systems or approaches in other fields.